# Design note: grouping Compliance API activity types for an admin dashboard

Our dashboard sorts entries from `GET /v1/compliance/activities` into panels. Matching on name prefixes looked simple, but it misfiles several types, so each panel uses an explicit list.

**Skills panel includes plugin types.** A skill that works as a plugin is not logged under the matching `claude_skill_*` type. Its events arrive as `claude_plugin_created`, `claude_plugin_deleted`, `claude_plugin_enabled`, `claude_plugin_disabled`, `claude_plugin_version_created`, `claude_plugin_served_version_updated`, `claude_plugin_security_scan_completed` and `claude_plugin_security_scan_override_updated`. Swapping the word "skill" for "plugin" is not a safe mapping, because `claude_skill_replaced` maps to `claude_plugin_version_created`.

**Two kinds of scan stay separate.** Skill scans belong with skills: `claude_skill_security_scan_completed` reports a scan finishing with a verdict, and `claude_skill_security_scan_override_updated` reports an administrator allowing a version despite the verdict, or that allowance being revoked. Claude Security scan projects get their own panel, listing `claude_security_scan_project_asset_added`, `claude_security_scan_project_asset_removed`, `claude_security_scan_project_asset_updated` (a repository's scan settings such as branch or directories) and `claude_security_scan_project_ownership_transferred`. Knowledge documents, such as a project's threat model, sit there too, under `claude_security_knowledge_document_created`, `_deleted`, `_updated` and `_version_restored`. The last one means an earlier version became the newest version again.

**Claude projects are a third panel.** `claude_project_viewed` logs a view, and `claude_project_tags_updated` logs tag values being set or changed for some keys, or removed for others.

**Configuration catches two stragglers.** `cli_plugin_exec_policy_updated` lacks the `claude_` prefix and records an admin setting or clearing the per-op permission ceiling for a plugin CLI. `claude_pubsec_identity_configured` records an update to a public sector organization's SAML IdP (identity provider) configuration.